**Worked Example: A Supplier Bill and a Bank Statement in Taokeh**

Suppose the owner of a small shop keeps her books in the Taokeh accounting software and has linked Claude to her company with the Taokeh connector. She has a supplier bill and a bank statement to deal with.

*The bill.* She hands the supplier bill to Claude, and Claude is the party that reads the document. Claude sends the fields to Taokeh. According to the Taokeh listing, Taokeh's server checks those fields, recomputes the arithmetic and files the draft, and it never calls a language model on connector requests.

The bill now exists in Taokeh as a pending draft, which is not yet posted. Someone in the company checks the draft against the original bill and approves it in Taokeh, and only that approval posts it. A receipt would follow the same path.

*The statement.* The bank statement lines land in a review queue, where a person confirms each one.

*Other drafts.* The connector's draft-creating tools include `create_bill_draft` along with many others: `create_asset_draft`, `create_asset_disposal_draft`, `create_bank_account_draft`, `create_bank_clearing_draft`, `create_contact_draft`, `create_contra_draft`, `create_credit_note_draft`, `create_customer_refund_draft`, `create_debit_note_draft`, `create_delivery_order_draft` and `create_delivery_order_invoice_draft`.